A wedding photographer asks Claude to log a call with a new inquiry, whose email signature spells the address with capital letters. She wants the person added to HubSpot only if they aren't there already.

The `crm-autopilot` skill in Anthropic's small-business plugin gives Claude two rules for this moment. First, always normalize the email address to lowercase before lookup, because the skill's gotchas reference says HubSpot matches duplicates on the exact address and treats different letter case as distinct. Second, announce the new contact's creation before writing it, so the owner can catch a contact that the search missed. The skill's example of good behavior reads:

> Searched HubSpot for `sarah.lin@acme.com` (case-insensitive) — no match. Creating new contact: Sarah Lin (sarah.lin@acme.com). Announcing before write.

If the photographer recognizes the name, the announcement lets her say so before a duplicate exists.